When messages fail in Outlook or the model menu is absent, and requests pass through an LLM gateway set to `gateway_api_format: anthropic`, the gateway may offer no model ID that Claude for Outlook accepts. Outlook needs Claude Opus 4.7 or later, or Claude Sonnet 5 or later. The IT team serves one under an accepted ID, for example `claude-opus-5`, or Claude Opus 4.7 as `claude-opus-4-7`. It then adds that ID to the `GET /v1/models` response and permits users' tokens to call the model. Last, each user closes and reopens the Claude pane.